Binary data that a native SDK hands back as a pointer and a length has to become a managed `array<Byte>^` for C# code. The Zoom plugin's Windows Video SDK guide does this in C++/CLI by rejecting bad input (`nullptr` is returned when the buffer is null or the length isn't positive), creating an array of that length with `gcnew`, and copying the bytes across. Freeing the native buffer afterward may be required by the SDK, the guide notes. The copy itself is done by `Marshal::Copy`.

```cpp
array<Byte>^ ReceiveData() {
    unsigned char* buffer = nullptr;
    int length = 0;

    m_pNative->receiveData(&buffer, &length);

    if (!buffer || length <= 0) return nullptr;

    array<Byte>^ result = gcnew array<Byte>(length);
    Marshal::Copy(IntPtr(buffer), result, 0, length);

    m_pNative->freeBuffer(buffer);
    return result;
}
```